# Worked example: an empty Claude for M365 history on a Windows PC

An analyst opens Excel on Windows and finds that the Claude for M365 add-in lists none of last week's conversations. The add-in also asks for a sign-in. A support technician works through the case.

The technician starts with the Office account that is signed in, which is the first thing to check whenever chat history looks missing on Windows. The analyst had switched to a second Office account that morning.

That switch explains the empty list. On Windows the add-in's store is divided by signed-in Office account: the webview2 folder holds one folder for each account. Inside each are an IndexedDB folder named after the add-in's address and a Local Storage folder. The latter is a single database for the whole browser profile, shared by every address, unlike macOS, where local storage is kept per address.

The switch explains the prompt as well. An Office account or Office app that has storage of its own needs its own sign-in to the add-in.

The analyst signs back in to the original Office account, and the history returns with nothing to copy or repair.

Had the prompt kept appearing at every launch, the technician would have suspected that the storage holding the sign-in was not being kept. On desktop, the likely causes are a virtual desktop that does not keep the user profile and cleanup that deletes Office's add-in storage. For someone working in a browser, a setting or policy that clears site data, or that uses temporary profiles, is likely to remove the sign-in each time the browser closes.